**Q: Which models' reasoning survives if I switch a running conversation over to Claude Opus 5.6?**

It depends on the model class. Reasoning carries over to Claude Opus 5.6 from Claude Opus 5.5, Claude Sonnet 5.6 and Claude Haiku 5.5, and from the earlier models in each of those three classes. A conversation that began on Claude Opus 4.8 or Claude Sonnet 5 is covered, for instance.

The Claude Fable and Claude Mythos classes are narrower. Only Claude Fable 5.2 and Claude Mythos 5.2 pass their reasoning along to Claude Opus 5.6.

In every case, send the full conversation history after the switch. The API drops the thinking blocks (the stored reasoning from earlier turns) that Claude Opus 5.6 can't read and doesn't charge for them.